**`ui.render hook skipped` and `does not validate` in the Claude Code debug log**

These two strings are what to search for when you suspect that your mod's row in the band, the area above the prompt, is missing because its tree doesn't validate. The tree is what the mod's `ui.render` hook returns. Start a session that writes a debug log:

```bash
claude --debug
```

Then search the log for either string. A matching line names what is wrong, so fix what it names.